**Workflow run versus roster at large scale (Claude Managed Agents, beta)**

A dynamic workflow run handles work with many pieces, such as hundreds of documents, better than a roster, the list of subagents a coordinator can delegate to. Any agent whose work splits into independent pieces should have dynamic workflows in addition to its roster, along with a `system` prompt line saying when to start a run. In Python:

```python
agent = client.beta.agents.create(
    name="Records analyst",
    model="claude-opus-5-6",
    system="Delegate independent sub-tasks to copies of yourself. When a request covers hundreds of documents, start a workflow run that reads them in parallel and combines the findings.",
    multiagent={"type": "multiagent_20261001",
                "subagents": {"type": "enabled", "predefined_agents": [{"type": "self"}]},
                "workflows": {"type": "enabled"}},
)
```